**Troubleshooting table: silent bot and unsent messages**

The troubleshooting table in the chatbot setup example of the partner-built Zoom plugin (Anthropic's knowledge-work-plugins repository) treats two delivery problems of a Zoom Team Chat bot separately. For "Bot doesn't respond", it advises checking that ngrok, the tool that exposes the local server during testing, is running and that the URL is correct. For "Messages not sending", it advises verifying that the Bot JID and Account ID are correct; the example keeps these in `ZOOM_BOT_JID` and `ZOOM_ACCOUNT_ID`.